**Our `inspection-to-capa` run paused at Gate 1 and the NCR had no citation. Once I add the requirement, it moves on, right?**

No. In this Claude for Manufacturing skill, a missing citation is one reason a nonconformance report (NCR) is not ready, but it is not the gate. Fixing the citation does not unblock the chain; only the quality owner's confirmation does.

Gate 1 is a pause after step 2, the step where the NCR is written, and the chain states it: "Paused at Gate 1, after step 2. The NCR is a draft. A quality owner confirms four things before step 4 — the finding, the cited requirement, the suspect scope, and the containment plan." Step 4 is where tickets, inspection data and production history are read together.